An IP allowlist that is on blocks requests from a new address until someone adds that address. This includes an organization's own office after it moves to a different IP address. The Claude Admin API (beta) lets the organization's own systems make the addition. The same API covers any other change to the list, such as removing ranges that are no longer used, and it can read the list for an audit.